Two colleagues at a survey company compare notes. Both use a build of their team's MCP App, which shows the company's results page in an `<iframe>`. Jonas uses the connector that is listed in the Connectors Directory, while Aisha pasted a staging server's URL into Claude. The page behaves differently for each of them.

Claude applies different rules to embedded sites (websites loaded inside an MCP App's view) depending on the kind of connector. A directory connector has a listing in the Connectors Directory. A custom connector is one that a user adds to Claude by URL, and for embedded sites it counts as custom when its address also matches no directory listing.

A Verified listing must allow the origin, and a Community listing is blocked. For Aisha's custom connector, she must allow the origin in a conversation, which is available to a limited set of organizations and not in every conversation.